**Design note: a conversation type with compaction for a Go service**

*Goal.* Our service holds multi-turn conversations with `claude-opus-5-6` through the Anthropic Go SDK, and we want compaction, the Claude API's beta context edit that returns a summary in a compaction block.

*Decision 1: use the beta client.* Context editing and compaction are configured through `ContextManagement` on `anthropic.BetaMessageNewParams`, so turns go through `client.Beta.Messages.New`. That field is an `anthropic.BetaContextManagementConfigParam`, and its `Edits` slice holds `anthropic.BetaContextManagementConfigEditUnionParam` values.

*Decision 2: build the parameters once.* Compaction needs two settings together: the `compact-2026-01-12` beta in `Betas`, and an `OfCompact20260112` entry in `Edits`.

```go
params := anthropic.BetaMessageNewParams{
    Model:     "claude-opus-5-6",
    MaxTokens: 16000,
    Betas:     []anthropic.AnthropicBeta{"compact-2026-01-12"},
    ContextManagement: anthropic.BetaContextManagementConfigParam{
        Edits: []anthropic.BetaContextManagementConfigEditUnionParam{
            {OfCompact20260112: &anthropic.BetaCompact20260112EditParam{}},
        },
    },
    Messages: []anthropic.BetaMessageParam{ /* ... */ },
}
```

*Decision 3: store replies with `.ToParam()`.* We considered constructing assistant turns with a helper, but `NewBetaAssistantMessage` is not part of the Go SDK. After each call, the response is converted and appended to the history.

*Decision 4: count compaction blocks, never record their text.* A compaction summary can hold secrets. Our monitoring increments a counter when a block asserts to `anthropic.BetaCompactionBlock`, and the blank identifier discards the value so that it cannot be displayed or logged from this loop.

```go
resp, err := client.Beta.Messages.New(ctx, params)
if err != nil {
    log.Fatal(err)
}
params.Messages = append(params.Messages, resp.ToParam())

compactions := 0
for _, block := range resp.Content {
    if _, ok := block.AsAny().(anthropic.BetaCompactionBlock); ok {
        compactions++
    }
}
```